**The built-in `claude` agent in Claude Code**

The `claude` agent is a built-in catch-all in Claude Code. Claude uses it when a task doesn't fit a more specialized agent, and it has every tool available to subagents. It has no model of its own and follows the subagent model order when Claude spawns it as a subagent. The `claude` agent is also the default agent for a dispatched background session, where the permission mode it starts in depends on how the session was started.